Tomás, a data analyst, works in a Linux shell on his Windows laptop through WSL (Windows Subsystem for Linux). He has several MCP servers set up in Claude Desktop and wants the same ones available in Claude Code. He runs:

```bash
claude mcp add-from-claude-desktop
```

Some of his servers are left out of the import, and he wants to know which ones and why. Since Claude Code 2.1.333, this command on WSL skips servers with values that look like Windows paths or that use unset variables, and it names each server it skips. It also says which config file it imports from. Tomás can read the output to see which file was used and which entries were passed over, then check those entries for a Windows-style path or a variable that isn't set.